**Qt vs GTK: threading in Zoom SDK apps**

According to the Qt vs GTK comparison in the Zoom plugin's "SDK Wrappers and GUI Integration" guide, the two Linux toolkits handle threading differently. Qt uses signals/slots plus QMetaObject, while GTK uses the Glib main loop plus idle callbacks. The guide, part of Anthropic's knowledge-work-plugins repository, shows the Qt approach in a video callback that makes a thread-safe UI update through Qt's event system:

```cpp
QMetaObject::invokeMethod(m_videoWidget, [this, frame]() {
    m_videoWidget->updateFrame(frame);
}, Qt::QueuedConnection);
```